Felix, a freelancer, returns to some client projects only twice a year. He knows Claude Code clears out old conversation records, so he wrote a script to back up Claude's saved notes about each client's project before they vanish.

The automatic cleanup doesn't touch those notes. Claude Code deletes old session transcripts once the `cleanupPeriodDays` retention period passes, but the memory files in the auto memory directory are excluded from that sweep. The `MEMORY.md` index and the topic files beside it, stored by default in `~/.claude/projects/<project>/memory/`, remain until Felix or Claude edits or deletes them.

When a client engagement ends and its notes are outdated, waiting won't remove them; Felix can delete those files himself.